With AWS credentials (an access key ID, a secret access key and a session token), a Region and a workspace ID, a memory can be added to a memory store through a signed request:

```bash
curl https://aws-external-anthropic.$AWS_REGION.api.aws/v1/memory_stores/$MEMORY_STORE_ID/memories \
    -H 'Content-Type: application/json' \
    -H 'anthropic-version: 2026-10-21' \
    -H 'anthropic-beta: agent-memory-2026-07-22' \
    --aws-sigv4 "aws:amz:$AWS_REGION:aws-external-anthropic" \
    --user "$AWS_ACCESS_KEY_ID:$AWS_SECRET_ACCESS_KEY" \
    -H "x-amz-security-token: $AWS_SESSION_TOKEN" \
    -H "anthropic-workspace-id: $ANTHROPIC_AWS_WORKSPACE_ID" \
    -d '{"content": "Meeting notes", "path": "/projects/foo/notes.md"}'
```

The key pair goes to `--user`, the token to `x-amz-security-token`, and the workspace to `anthropic-workspace-id`. This is the beta Create a Memory call as made on Claude Platform on AWS.